**An onboarding conversation: "Our gateway hides response headers"**

*New engineer:* Our gateway passes only bodies back from the Claude Messages API. We run Sonnet 5.5, which has preserved thinking. Can we still diagnose prefix breaks, where an edit to earlier turns invalidates later `thinking` blocks?

*Mentor:* Yes. The API reports a break in three ways, and two of them are in the body. In order of reliability they are the `input_transformations` response field, the `anthropic-thinking-prefix-mismatch` header when it is present, and the 400 text in `error` mode. The first is the contract, and you get it by sending the `thinking-binding-controls-2026-08-01` beta request header.

*New engineer:* So we lose the middle one. How much does that cost us?

*Mentor:* Little that we could count on. Anthropic has not published that header, so it can change or stop without notice. A partner cloud's proxy isn't guaranteed to forward it either. Its detail, meaning the kind, pattern and changed path, appears only for blocks that our own organization created. For any other block it carries the bare fact. When it's missing, write down "no diagnosis", never "no break".

*New engineer:* Where do we get a changed path, then?

*Mentor:* Replay a test conversation with `thinking.block_binding.prefix_mismatch_behavior` set to `"error"`. The 400 message holds the same diagnosis for code that never sees headers, and it usually closes with a sentence like this one:

```text
Content that preceded this block when it was created is missing from this request, starting at `messages.2`.
```

*New engineer:* Can I write a regular expression for that?

*Mentor:* Only as an optional extra. The wording varies with the kind of edit, and sometimes the sentence isn't there at all.